**Design note: the performance columns of a results row**

Our eval runner for a Claude API application writes one row per test case and repetition. This note settles what the performance columns of that row hold.

*Tokens.* Each row stores four counts: input, output, cache-read and cache-write tokens. All four are copied from the `usage` block of the API response. We rejected estimating tokens from string length, since the error in such estimates is large enough to make the cheaper of two variants look like the more expensive one.

*Cost.* The cost column is computed from those four counts and the rates of the model that the row actually ran on. Cache rates are part of the calculation, and the price of a cache read differs by model, so the lookup is keyed on the row's model. A flat assumed rate is never used.

*Judge spend.* Some cases are scored by an LLM judge, meaning a second model call that rates the output. Its spend goes in `judge_model` and `judge_usage` and stays out of the cost column. Blending the two would hide or dampen the cost gap between variants.

*Latency.* The model-latency column times the final successful request and nothing else. Four things are excluded:

- client-side retries
- backoff sleeps between retries
- time queued locally behind a semaphore (the runner's concurrency limiter)
- post-processing of the output

If these were counted, the variant that happened to hit more transient errors would appear slower. Total wall-clock time is still useful for planning runs, so it gets a separate column.